**Cold first requests came back after we tuned effort. The system prompt is untouched, so what broke?**

*Our boot-time cache primer worked for months. Last week we changed the effort level in the main service and nothing else.*

Check whether the primer still sends the old value. On the Claude API, thinking and effort settings are both rendered into the prompt, and prompt caching is a prefix match on that rendered prompt. A `max_tokens: 0` pre-warm with different settings can therefore write a cache entry that your real requests never read, even with identical system text.

Give the pre-warm the same effort value as the service, and the same `thinking` value if the traffic uses adaptive thinking. After redeploying, look at `cache_read_input_tokens` on the first real request. If it still misses, consider other causes, such as an expired TTL.